Direct system attacks or accidents, information theft and exposure to malicious content are three hazards to guard against when Claude automates a browser. The matching precautions that Anthropic suggests are an isolated virtual machine or container with minimal privileges, withholding sensitive data like account logins from the model, and possibly a domain allowlist. The stated rationale is that browser automation carries risks unlike those of chat interfaces or standard API features, more so on the internet. This guidance is in the safety considerations of the `browser-use-demo` README in `claude-quickstarts`.